Missing data is never a reason to drop a chart or substitute a placeholder under Anthropic's initiating-coverage skill, found in the financial-services GitHub repository. Claude is instead instructed to halt and name whichever of Tasks 1-3 remains unfinished. The dependencies explain the rule: 9 charts need the company research document (Task 1), 8 need the six-tab financial model (Task 2), 6 need the valuation tabs added to it (Task 3), and 2 need access to external data. All of these are prerequisites for Task 4, Chart Generation.